Two ways into Claude Code are closed by default in Claude for Government. One is passing a flag on the command line to load a plugin, agent, or connector file; the control is **Sideloaded plugins**, and it affects the command-line tool alone. The other is Claude Code registering itself to launch, prompt already filled in, from a link in a web page or editor; the control is **Opening from the browser**. Each starts at **Blocked** on the **Config** page, for agencies with Claude Code early access.